**What subject string should a GitHub Actions admin rule use?**

*I'd like the `org:admin` rule to work from whatever branch I'm on, so I was about to end it with a star.*

Drop the star and pin one protected branch. In a Claude Workload Identity Federation rule, `subject_prefix` is compared exactly unless its last character is `*`.

```text
Use:    repo:my-org/my-repo:ref:refs/heads/main
Avoid:  repo:my-org/my-repo:*
```

The first value matches only that subject. The second covers far more than your branches: `pull_request` runs match it too, including those triggered from forks. Under the wildcard, any person able to open a pull request against the repository can mint an `org:admin` token, which grants access to your whole Claude organization.